Extended thinking is the Claude API mode in which the developer sets the thinking budget, using `thinking: {type: "enabled", budget_tokens: N}`. In Anthropic's evaluations, adaptive thinking, where Claude determines how much to think, reliably performs better. This Python SDK request uses extended thinking on Claude Opus 4.6, where the mode is accepted but deprecated:

```python
client = anthropic.Anthropic()

client.messages.create(
    model="claude-opus-4-6",
    max_tokens=16000,
    thinking={"type": "enabled", "budget_tokens": 10000},
    messages=[{"role": "user", "content": "..."}],
)
```